A developer for a podcast show-notes tool writes a test asserting that a capped agent run never costs more than its limit. The test fails: the run paused, but its final cost landed slightly above the number he set.

That overshoot is expected with a Claude Managed Agents session budget, the spend cap set when a session is created. Enforcement is a pre-request gate. Before every model request, the platform checks whether the consumed list cost (usage priced at public rates) has reached the cap, and it pauses the thread if so. A request that begins under the cap and crosses it is allowed to complete.

The gate therefore lets the final figure exceed the cap by at most one model request per running thread; async tools still open at the cap can add more. The budget bounds new work and is not an exact stop, so his test should allow a margin and check for `stop_reason: budget_reached`.